**How do I see the change history for one memory my agent keeps rewriting?**

Use the version list call on the memory store. In Claude Managed Agents, memory stores (in beta) record each change to a memory as an immutable memory version. The Python SDK lists a store's versions newest first, and passing `memory_id` narrows the results to one memory:

```python
versions = client.beta.memory_stores.memory_versions.list(
    store.id,
    memory_id=mem.id,
)
for version in versions:
    print(f"{version.id}: {version.operation}")
```

Here `store` is your memory store and `mem` is the memory you're investigating. Every listed version carries an `id` and an `operation`. Since the most recent change sits at the front, `versions.data[1].id` gives you the second-newest version in the filtered history.